Zacks Data is a plugin listed in the Claude marketplace, at claude.com/marketplace/plugins/zacks-data. It offers financial data from Zacks Investment Research for use inside an AI chat. The listing's tagline describes the plugin as "Trusted Financial Data from Zacks Investment Research," and the page includes an "Add to Claude" link.